**`skill.md` and the guided setup of the Managed Agents TypeScript MCP server**

`skill.md` is the file in the Claude Managed Agents TypeScript MCP server quickstart (anthropics/claude-quickstarts) that holds the mental model, setup for both clients, gotchas and debugging notes. The guided setup hands it to Claude with three commands:

```bash
cd managed-agents/mcp-server-typescript
bun install
claude "walk me through setting this up"
```

After the last command, Claude reads `skill.md`, asks which client you are targeting, and follows the path for that client.